**Can my custom tool be called `read`?**

*Our internal MCP server has a tool named `read`. I want to declare it as a custom tool on a Managed Agents agent. If that clashes with something, I figured I'd call it `mcp__read` so its origin is obvious. Any problem?*

Both names are off limits. Claude Managed Agents (beta) doesn't let a custom tool's `name` match one of the built-in agent tools, and `read` is one of those, as is `bash`. Your fallback fails for a different reason: the prefixes `mcp__` and `ant__` are reserved, so a custom tool name can't begin with either.

Rename the tool to something like `docs_read`. It uses permitted characters, avoids the reserved prefixes, and works as long as no other tool on the agent has that name.